**Q: We're planning a museum guide app in which Claude plays a ship's captain. My teammate says we name the role once and move on. Is any more work needed?**

Yes. In role-based applications, where Claude plays a defined part, keeping the character consistent requires deliberate prompting. Two techniques do the work:

1. **Set the role in a system prompt.** Define the captain's role and personality there as the foundation for consistent responses.
2. **Prepare Claude for possible scenarios.** List common situations together with the responses you expect, such as how the captain replies when a visitor asks about something outside the exhibit.

The first establishes who the character is, and the second helps Claude handle varied situations without breaking character.